**Q: If I set a connector to "Always allow" on a custom role in Claude Enterprise, do confirmation prompts just vanish for those members? And what does "Blocked" look like from Claude's side?**

"Always allow" on the role makes the connector's tools available and gives members a choice. Each member can then set their own approval to "Always allow" to skip the per-call confirmation. The organization-wide tool policy still caps this, so a stricter policy on a tool overrides the role's grant. "Blocked" is the opposite end: the connector or tool is hidden, and Claude can't see it or call it. Both levels are set on the role's Connectors tab and apply only to members whose role is set to "Custom."